**Can I roll out the corporate launcher to every machine centrally?**

*We have a mixed fleet, Windows laptops included. Must each developer export the launcher variable by hand, and will a central push cover everyone?*

Manual exports aren't necessary. Claude Code managed settings can deliver the `env` block across a fleet, and that block can carry `CLAUDE_CODE_PROCESS_WRAPPER`, the variable that starts Claude Code's own processes through your launcher.

It won't cover Windows. The variable is ignored there because the launcher depends on `exec`, so processes start unwrapped with only a debug log warning. Plan for those machines as unwrapped. Versions before v2.1.208 ignore it too.

A running background service and open sessions read the variable once at startup. Run `claude daemon stop --any`, restart open `claude` sessions, and confirm the result with `/status`.